If you work on a plugin but can't submit it to the Claude plugin directory yourself, you also can't run the directory's validation on your own. Ask someone who is able to submit to select **Validate** for you. The reason is access: that button is part of the plugin submission form in the developer portal on claude.ai, and the portal admits the people who can submit.